Keeping a person in control of an agent that can edit ad campaigns is the reason new campaigns begin paused in Adspirer Social Ads. The agent, available through the Claude marketplace for Meta Ads and TikTok Ads, holds both read and write access to campaigns and handles planning, launching and autonomous running. According to its listing, strategy and approval of moves stay with the user, and the paused start means nothing goes live without that user.